Some of a change manager's colleagues can't wait to try the new AI assistant, while others ignore every announcement about it. One email to everyone satisfies neither group. Jamf faced a range of readiness when it rolled out Claude Enterprise, and Anthropic's case study reports its approach. The company's internal campaign, called "Work on What Matters," uses a four-persona framework to meet employees at their readiness level. For skeptics, the message is deliberately low-stakes: "You don't have to overhaul anything. Just try automating one thing you'd rather not do." The request is limited to a single unwanted task, with no change to the rest of a person's routine. The case study says Jamf's adoption pattern reached employees who were initially skeptical.